**Fork in the Claude Agent SDK**

Fork is a Claude Agent SDK session option that creates a new session starting with a copy of the original session's history. A session is the conversation history the SDK accumulates while an agent works. The original is left unchanged, which sets fork apart from continue and resume, since those add to an existing session. Use fork to try an alternative approach while keeping the option to go back.